**Choosing between `verifier_key` and `public_key` in a Go service**

Each entry of `log_keys`, returned by `GET /v1/compliance/transparency_log/keys` for the Access Transparency transparency log (beta, Compliance API), supplies one key in two encodings. Which one a Go service loads depends on what performs the signature check.

*Use `verifier_key` with tlog-tiles tooling.* The field is a C2SP note-verifier string laid out as `<origin>+<key_hash>+<base64 key>`. When the entry's `algorithm` is `ecdsa_p256_sha256`, any tlog-tiles tool with support for ECDSA note keys takes the string, and the Go module `github.com/transparency-dev/formats` is one example. That compatibility statement concerns the ECDSA keys only.

*Use `public_key` with general cryptography code.* It is the base64 DER `SubjectPublicKeyInfo` with nothing in front. The base64 part of `verifier_key` cannot be handed to a DER parser unchanged, since a type identifier precedes the key:

| `algorithm` | Prefix inside `verifier_key` | Signature to check |
| --- | --- | --- |
| `ecdsa_p256_sha256` | byte `0x02` | ASN.1 DER ECDSA P-256, over the SHA-256 of the note body |
| `ml_dsa_65` | byte `0xff`, then `axt.anthropic.com/ml-dsa-65` | ML-DSA-65 (FIPS 204), over the note body, empty context string |

The note body is the part of a checkpoint before its blank line.

*Filter first, whichever field you use.* Read `algorithm` and drop entries you cannot verify before parsing `verifier_key`. Checkpoints served from February 5, 2027 carry both an ECDSA and an ML-DSA-65 signature, and `log_keys` lists the ML-DSA-65 key once it starts signing. An ECDSA-only service therefore has to skip that entry and tolerate more than one signature line.